**`MessageCreateParamsSystem?` and its two members**

The union `MessageCreateParamsSystem?` has two members, `string` and `List<TextBlockParam>`, and the trailing `?` makes it nullable. In the Claude API C# SDK it is the declared type of `System`, the request property for the system prompt. Either member can be assigned: plain text, or a list of text blocks. The list form must be a concrete `List<TextBlockParam>` for the implicit conversion to apply.

```csharp
// string member
System = "You review pull requests.",

// list member
System = new List<TextBlockParam> {
    new() { Text = "You review pull requests." },
},
```